**Four mistaken beliefs about `ant` CLI admin sessions**

An admin session here means signing in with `ant auth login --profile admin --admin` and exporting the resulting `org:admin` access token to `ANTHROPIC_AUTH_TOKEN`, with `ANTHROPIC_API_KEY` unset, in order to call the Claude Admin API.

**"The sign-in only affects the terminal I typed it in."** It also switches the CLI's active profile to `admin`, and your other shells share that setting. Any client in them that relies on the active profile, the `ant` CLI included, can run as an admin until you switch back. Before signing in, run `ant profile list` and record the entry with the asterisk. If that was `default`, `ant profile activate default` restores it.

**"Activating another profile stops my admin shell from acting as admin."** In the shell that exported the token, the SDK and the CLI attach it to every call regardless of the active profile.

**"The exported token refreshes itself."** It is short-lived, and nothing renews the copy in the variable. Once calls come back with 401, run the export again, which gets a new token if the previous one has expired:

```bash
export ANTHROPIC_AUTH_TOKEN=$(ant auth print-credentials \
  --profile admin --access-token)
```

Should the 401 responses continue, repeat the `ant auth login` command you originally used and then export once more.

**"Switching back removes the admin credential."** The credential remains on disk. If your next admin session won't need it, `ant auth logout --profile admin` deletes it and revokes its tokens on the server. If `admin` is the only profile you have, there is nothing to switch to, so run `ant auth logout --all`, which revokes the tokens and removes every profile and credential.